A browser, a phone, a desktop app, Claude Code, Claude in Chrome and Claude in Slack can all be signed in to one Claude account, and a single action disconnects them all without delay. Mobile devices are covered even though the action itself currently can't be started from the iOS or Android apps. It is the option to log out of all active sessions, in Settings > Account at claude.ai.